**Q: I added a defensive check on an API response in the `ant` CLI so users get a clearer error. Surely that passes review?**

It doesn't, if the code could go on without the check. REVIEW.md in anthropics/anthropic-cli treats as Important a new runtime check of an API response, including a model's tool input, or a new runtime type check of input the caller's types cover. A clearer error for a value that would fail anyway is no justification, and neither is idiom or robustness. Four cases are exempt: a null check on an optional value, a value deciding a security or permission question, a tool runner parsing a model's tool input into the tool's declared type, and reading into a possibly non-object error body where the read would otherwise throw, with its fields still passed through as-is.